"Can we just move it to another cloud and keep the old model?" asks the developer who inherited a bakery chain's tool for drafting replies to catering inquiries. The tool was built on Claude Haiku 3 through the Claude API, and nobody wants to rewrite it during the holiday rush.

Changing clouds won't help. Claude Haiku 3 and Claude Haiku 3.5 are both retired on the Claude API, on Amazon Bedrock, and on Claude Models on Google Cloud (Google managed), so the tool has to migrate.

To stay in the Haiku family, the developer moves to Claude Haiku 5.5, replacing `claude-3-haiku-20240307` with `claude-haiku-5-5`. The ID swap is one step. The Messages API code also needs every change required when coming from Claude Haiku 4.5, plus further changes to tool versions, stop reasons, trailing newlines and prompts.